# Decision guide: choosing an exception in the C# Claude SDK

The C# SDK for the Claude API offers exceptions at several levels of breadth. Most live in `Anthropic.Exceptions`. Pick the level that matches what the handler needs to know.

**One specific cause.** Each error code, a value that names a single cause within an error type, has its own class. The spend-cap code maps to `Anthropic.Models.AnthropicEnforcedSpendLimitReachedException`. Put it before `AnthropicRateLimitException`, which also catches it, since a class catches its subclasses.

**One HTTP status.**

| Status | Exception |
| --- | --- |
| 400 | `AnthropicBadRequestException` |
| 401 | `AnthropicUnauthorizedException` |
| 403 | `AnthropicForbiddenException` |
| 404 | `AnthropicNotFoundException` |
| 409 | `AnthropicConflictException` |
| 413 | `AnthropicContentTooLargeException` |
| 422 | `AnthropicUnprocessableEntityException` |
| 429 | `AnthropicRateLimitException` |
| 504 | `AnthropicGatewayTimeoutException` |
| 529 | `AnthropicOverloadedException` |

**A status family.** Use `Anthropic4xxException` for all 4xx responses and `Anthropic5xxException` for all 5xx responses. For a 402, which has no class of its own, catch `Anthropic4xxException` and compare `StatusCode`.

**Anything the service reported.** `AnthropicApiException` handles every error response, and `AnthropicSseException` handles an error event in a stream. `AnthropicServiceException` handles the two together.

**Network trouble.** `AnthropicIOException` covers a connection that fails before a response arrives. A drop mid-stream calls for .NET's `System.IO.IOException`, and a client timeout calls for `System.Threading.Tasks.TaskCanceledException`.

**Nearly everything.** `AnthropicException` covers all of the cases above apart from those two .NET exceptions.

The retry count is a related choice. The SDK retries a failed request up to twice by default, for three attempts in total. Change that with `MaxRetries` on the client, or set it to `0` for no retries. The equivalents are `max_retries` in Python, `maxRetries` in TypeScript and PHP, `.maxRetries()` in Java, `option.WithMaxRetries()` in Go, and `.max_retries()` in Rust.